**Self-service or escalation? Routing Enterprise Frontier Safeguards access requests**

Some changes around Enterprise Frontier Safeguards (EFS), a Claude Platform beta feature, can be made in the Verification Portal (portal.anthropic.com), while others need Anthropic. In the portal, **Internal use** means that only your team uses Claude, and **Customer use** means that people outside your business use your product or service.

| Request | Route |
| --- | --- |
| A linked organization doesn't process protected health information (PHI) but has no EFS access | Click **Change** at the end of the portal's EFS page and answer the PHI question. If **Change** or the question is missing, ask your account team. |
| Return from **Customer use** to **Internal use** | Anthropic support only. |
| Remove a record that an organization doesn't process PHI | Anthropic support only. |
| Move from **Internal use** to **Customer use** | Support handles some cases, for example when the company accepted the EFS terms, or when the organization has Cyber Verification Program access or any form of zero data retention. |
| Use EFS alongside another Anthropic access program | Tell your account team or support which programs your organizations use. |

Three cautions go with the table. First, a company with both a Business Associate Agreement (BAA) and Legacy Zero Data Retention (ZDR) must not answer **No** to the PHI question for its current organization, which might already hold PHI. Second, a switch to **Customer use** ends access that is only for internal use and can block some requests. Third, certain access programs can't be combined with EFS, although the Cyber Verification Program can.